`Currency`, a field in the `## Business context` block of Anthropic's Small Business plugin, holds the ISO 4217 code the business invoices in, and the plugin's currency and locale rule has skills emit amounts in it. A processor that settles in another currency is handled separately. A Stripe payout in EUR to a GBP business, for example, is shown in its own currency with the settlement currency named, and it is never silently converted.